Halfway through a refactor, Tomás sees a notice in his terminal that names a different model than the one he had been using, yet his work carries on. Later he learns that an administrator turned off his model in Model Garden, the Google Cloud console area where Claude models are enabled.

This is how Claude Code handles Google Cloud's Agent Platform (formerly Vertex AI) rejecting a session's model as unavailable in the project or region. It moves the session to another model and prints a message beginning `Switched to <fallback> because <model> is not available`. A model that isn't served in his region triggers the same behavior.

If Tomás has configured a fallback model chain, Claude Code goes to his configured fallback instead. Without a chain, some sessions fail and don't switch, such as those on a pinned model.